For reports, tax and portfolio data in a crypto tax account, an AI assistant can draw on `get_tax_report`, `export_report`, `get_tax_settings` and `get_portfolio`, along with `get_data_issues`, `get_amma_statement_status`, `get_dividend_reinvestment` and `get_pending_corporate_actions`. The same tool set includes `get_plans` and `get_summ_skill`. These ten names come from the Claude marketplace listing for the Summ connector.